**Briefing: the numbers going out and the numbers coming back**

Anthropic's Claude for Manufacturing plugin includes `supplier-quote-request`, a skill that prepares the RFQ package a plant sends when asking suppliers for quotes. The skill works from the position that "the quality of the package determines the quality of the bids." Two parts of the package deal with numbers: the volumes suppliers price against, and the format in which prices return.

**Outgoing volumes.** The demand picture has three labelled figures: historical usage, open demand, and forecast volume clearly marked as a forecast. Each carries its window and as-of date, or is replaced by an explicit statement of absence such as "no forecast supplied." Volume shapes price, since 100 a year is quoted very differently from 10,000 a year. A supplier cannot price against a missing row, and so a package that merely reports no usage lacks a demand picture.

Because a supplier prices against the usage total, Claude computes it in code and does not retype it. Four values are calculated over the rows: units consumed, number of purchase orders, number of receipts and the window they span. Each is recorded with its filter and as-of date in the figures block, per `shared/computed-figures.md`.

**Incoming bids.** Step 6 sets a response due date and mandates a bid structure with these elements:

- unit price at each quantity separately
- tooling priced separately
- tooling ownership
- lead time split into first article and production
- minimum order quantity
- currency
- validity period
- exclusions listed rather than implied

No other line in the package has as much leverage, in the skill's judgement. Absent a mandated format, three suppliers answer in three shapes and the buyer normalises each by hand, which makes the comparison partly the buyer's own reconstruction. Claude is directed to `reference/bid-comparability.md` for this step.